Three separate jobs sit behind one chronic illness app, and a different Claude model handles each. Daily check-ins and ordinary conversation go to Claude Sonnet. Tool calls in which accuracy matters most go to Claude Opus. Pulling symptoms and patterns out of transcripts, then rating them on the company's own severity scale, falls to Claude Haiku. This division of work is how the AI health assistant Juno is built, according to its Claude customer case study.